**The held-back budget and what it covers**

The held-back budget in a measured latency search pays for the final re-run on a Claude workload. It has two parts. One is a single fresh full pass, a run over the whole eval (less any tasks set aside) with the current setup included as the baseline. The other is two rounds of removing each kept change once, the step that gives each change its share. When the plan costs more than the budget allows, the rest of the plan is cut before this reserve is.